**`Admin permissions required` in Claude Code before v2.1.273**

`Admin permissions required` is the warning that Claude Code's `/install-github-app` wizard showed, before v2.1.273, when the GitHub CLI token wasn't authorized for an organization that enforces SAML single sign-on. From v2.1.273 on, the same condition produces `Single sign-on authorization needed`, which states that the `gh` token isn't authorized for the organization yet and gives the steps to authorize it. On an older version, the admin warning can therefore mean a missing single sign-on authorization.